**Briefing for developers extending the commerce-agents scheduled digest**

*Subject.* `run_morning_digest.py` in Anthropic's commerce-agents repository is a headless script that asks the merchant agent what needs attention today. Three names matter to anyone who adapts it, consumes its output or checks its behavior: `build_demo_agent`, `enrich_digest` and `run_digest`.

*`build_demo_agent` is the replacement point.* The script ships pointed at a mock merchant. Connecting it to a real business means substituting, for this function, a `MerchantAgent` over your own `MerchantBackend`.

*`enrich_digest` attaches records to digest items.* The condition is specific: a tool must have returned the item's `ref_id` during the turn. When that holds, the item carries the listing or change record that the `ref_id` identifies. This bears on delivery, where the scheduled-digest README draws a line between audiences. Systems should receive the `digest` field, and people should receive the text.

*`run_digest` is what the tests call.* The test file is `merchant-agent/runtime-messages-api/tests/test_scheduled_digest.py`, and it runs `run_digest` against the fake client `commerce_common.testing.FakeClient`.

| Name | Role |
|---|---|
| `build_demo_agent` | Function to replace with an agent over your `MerchantBackend` |
| `enrich_digest` | Gives an item its listing or change record when a tool returned its `ref_id` in the turn |
| `run_digest` | Run by the tests against `FakeClient` |